# Questions before a Windows telemetry rollout of Claude Desktop on 3P

*What does the OTLP headers helper do?*
In Claude Desktop on 3P (third-party deployments), `otlpHeadersHelper` (since 1.30096.1) is the full path to a script that outputs headers for your OpenTelemetry collector as JSON, for example `{"Authorization": "Bearer …"}`. The app passes it no arguments. Its headers override those from `otlpHeaders` and `otlpAuthMode`.

*Can the helper be a PowerShell file?*
Use an `.exe`, `.cmd` or `.bat` file on Windows. Chats, tasks and Code sessions normally rerun the helper as tokens rotate, and a failure halts their telemetry until it succeeds. A `.ps1` file, however, runs just once at the start, as does any helper for SSH sessions, WSL sessions or `grpc`. If that one run fails, telemetry, the app's own events included, goes out without the helper's headers.

*Will users be asked to approve it?*
Not when the path comes from an MDM profile, the local configuration file or the Enterprise Admin Console. From a bootstrap server, it takes effect only after user approval, except when machine-scoped device management set the server's address. The `trustBootstrapDelivery` key overrides this default.

*We want prompts in the collector but not Claude's responses. Is a per-user registry policy enough?*
No. The `userPrompts` category of `otlpContentCapture` also sends responses. To suppress them, keep `rawApiBodies` out of the list and set `OTEL_LOG_ASSISTANT_RESPONSES` to `0` in the `env` block of the highest-priority Claude Code managed settings, not a per-user Windows registry policy. Give `parentSettingsBehavior` the value `"merge"` there, or Claude Code can drop Claude Desktop's restrictions. Update all devices beforehand, since older versions still send responses.